Agents on the Claude API sometimes need new operator instructions partway through a session. Rewriting the system prompt to deliver them invalidates the prompt cache. To keep the cached prefix, leave the system prompt as it is and add the instruction to `messages[]` as `{"role": "system", ...}`. On supporting models this requires no beta header. Such an entry is called a mid-conversation system message.